Priya had spent a week working with Claude Code on a web app written in TypeScript, and she wanted the kind of code understanding that an editor's language tooling gives. A colleague pointed her to TypeScript LSP, a plugin listed in the Claude plugin marketplace on claude.com. The listing describes it as a "TypeScript/JavaScript language server for enhanced code intelligence." A language server is a program that analyzes source code so that a tool can navigate it and check it for errors. TypeScript LSP brings those language server capabilities to Claude Code, and it is meant for both TypeScript and JavaScript development. For Priya, that meant one plugin applied to her typed application code and also to the plain JavaScript files in the same repository.